Is exporting an environment variable the only way to authenticate a Java program that uses the Anthropic SDK? It is not. Setting `ANTHROPIC_API_KEY` works, and so does setting `ANTHROPIC_AUTH_TOKEN`, but the default client also accepts a login profile made with Anthropic's `ant` CLI. The same Java statement covers all three cases:

```java
var client = AnthropicOkHttpClient.fromEnv();
```

On a laptop where neither variable is set, the profile option comes from running `ant auth login`.